Match recaps for an amateur football league are supposed to go out on Sunday night, generated through Claude Platform on AWS. The developer tries shorter prompts and different inputs, yet every single request comes back with the same text:

```text
Outbound web identity federation is disabled for your account
```

Editing the prompt won't help, because the message is about the AWS account. When every request to Claude Platform on AWS returns it, the fix is one AWS command:

```bash
aws iam enable-outbound-web-identity-federation
```

The command is run once for each AWS account. It doesn't belong in the recap job or in front of each request. If the league later moves the generator to a second AWS account and the message appears there, that account needs its own single run.